**`--query WebIdentityToken --output text` in an STS federation check**

`--query WebIdentityToken --output text` makes `aws sts get-web-identity-token` print just the JSON Web Token (JWT), ready for a shell variable:

```bash
JWT=$(aws sts get-web-identity-token \
  --region us-east-1 \
  --audience "https://api.anthropic.com" \
  --signing-algorithm RS256 \
  --duration-seconds 300 \
  --query WebIdentityToken --output text)
```

Run this AWS CLI command from inside the workload. Posting the JWT to `https://api.anthropic.com/v1/oauth/token` with `curl -sS` and the header `content-type: application/json` then verifies a Claude API Workload Identity Federation setup, with no Anthropic SDK involved.